Actively is a plugin listed in the Claude marketplace under the description "1:1 account agents for GTM teams", where GTM stands for go-to-market. It gives users direct access, from inside Claude, to the always-on per-account agents of Actively AI. According to the plugin's listing, these agents help users drive the next best action and win more deals.